Late stages of a review system sit nearly idle at a company that makes school timetabling software. One stage has Claude Sonnet 5 look for bugs, the next merges duplicates, and the last ranks what remains. So few findings come out of the first stage that the others have little to sort.

The first-stage prompt never mentions the rest of the system. Whenever a code-review harness (the prompts and steps around the model) includes separate verification, deduplication or ranking, Claude Sonnet 5 should be told explicitly that at the finding stage its job is coverage, not filtering. A line such as this does it:

```text
Later stages deduplicate and rank findings. Your job at this stage is coverage rather than filtering.
```

The team should also check the prompt for leftover phrases like "don't nitpick." Claude Sonnet 5 might follow those more faithfully than earlier models did and withhold bugs it has already identified.